One feature can be designed for the smallest change with maximum reuse, for maintainability with elegant abstractions, or for a mix of speed and quality. Anthropic's Feature Development Plugin calls these focuses minimal changes, clean architecture and pragmatic balance, and assigns different focuses to 2-3 agents. The agents are named `code-architect`, and the `/feature-dev` workflow launches them in Phase 4, Architecture Design.